**Q: Off-by-one worry: a memory `insert` with line 2 puts the new text on line 2, pushing the old one down, right?**

No, the text goes after that line. The `insert` command of the Claude API memory tool (`memory_20250818`) places `insert_text` after line `insert_line` of the file at `path`. Existing lines 1 and 2 stay put in this call, and the new item follows them:

```json
{
  "command": "insert",
  "path": "/memories/backlog.txt",
  "insert_line": 2,
  "insert_text": "- Update the changelog\n"
}
```

To add text at the very beginning of the file, `insert_line` is `0`. Your application performs the edit, since the tool is client-side, and the recommended success string is `"The file {path} has been edited."`, here `The file /memories/backlog.txt has been edited.`